**`BM25Index` shares its API with semantic search**

`BM25Index`, the Python BM25 lexical search implementation in Anthropic's Claude with Google Cloud's Vertex AI course, provides the same API as the course's semantic search system. Both have `add_document()` and `search()` methods. This makes it straightforward to query the two in parallel and combine their results.

```python
store = BM25Index()
store.add_document({"content": chunk})
results = store.search("What happened with INC-2023-Q4-011?", 3)
```